Priya shares ownership of a health department's Claude for Government organization with two colleagues. She wants the directory to decide who can administer it, and she planned to begin with a small group that contains only one of them.

The first group-to-role mapping on the **Group mappings** page should be a group that holds all the organization's Owners, mapped to **Owner**. A role controls access to the admin portal, and once any role mapping exists, directory-linked members other than a Primary Owner get their mapped role or **User**. An Owner left out of that first group can therefore lose access to the portal. Priya should confirm that all three Owners are in the group before mapping it.

A group cannot be mapped to Primary Owner. That role is granted on the **Users** page.